**If I make my Claude Code artifact public, do strangers see the comments?**

*Our team has a long discussion going in the comments of an artifact. I'd like to share the page by public link now. Will the threads be shown to everyone, or wiped?*

Neither happens. An artifact is the web page Claude Code publishes to claude.ai, and a public link lets anyone on the internet open it without signing in. People whose only access is that link don't see the comments, and they have no way to add their own.

The threads already on the artifact stay where they are. You and the artifact's editors can keep reading them and replying to them after the page goes public. On Team and Enterprise plans, an Owner controls public sharing.